An administrator at a construction company turns off the organization-wide channel default for Claude in Slack, then watches Claude keep answering in the main workspace as though nothing changed. He doesn't remember making an exception for it.

Setup made the exception. On the Enterprise plan, launching Claude Tag setup for a single Slack workspace turns on that workspace's own enable switch. Claude Tag is the product that runs `@Claude` in Slack, and its **Respond in all channels** switch on the **Slack** page doesn't stop Claude in a workspace or channel whose own enable switch is on. Claude therefore keeps responding in that workspace.

To stop it, he opens the workspace's page from the **Channels** tab under **Claude's access** and turns off **Enable Claude Tag in this workspace** at the top of the **General** tab. A channel whose own switch is on still keeps Claude.